**Q: Total beginner here. Tutorials for the Anthropic API keep saying "messages". Is that just my prompt, or something more?**

It's more than the prompt. Messages represent the conversation between you and Claude, much like the exchange shown in a chat application. They come in two types. A user message holds content written by a human that you want to send to Claude. An assistant message holds a response that Claude has generated.

Picture a chat window. You type "What is quantum computing?", and that is a user message. The reply from Claude defining the term is an assistant message. In the Anthropic Python SDK, this conversation history goes into the `messages` parameter of `client.messages.create()`, the function that sends requests to Claude.